Certificate renewal is your responsibility in a Docker Compose deployment of Claude Platform MCP tunnels (research preview): you monitor the server certificate's expiry and renew it before that date. With programmatic access, the setup component does the renewal from `mcp-tunnel/`:

```bash
docker compose run --rm setup renew-cert --output=dir:/data
```

Without programmatic access, use `openssl` to sign a new server certificate with your existing CA and replace `data/tls.crt` with it.